Salespeople at a marketing agency run confidentiality agreements through a first check themselves, but the head of legal keeps finding that the results never reach her team. The commercial-legal plugin from Anthropic's claude-for-legal GitHub repository offers NDA triage that sales and business development staff can use before pinging legal. Its cold-start-interview skill includes a question on the NDA triage closing action: when someone finishes a triage, what should they do with the output? The skill gives three examples: email the output and the NDA to a team inbox, submit to the NDA workflow in the CLM (the contract lifecycle management system), or forward it to a contracts manager. Whatever she chooses, Claude is told to add it as a standing instruction appended to every NDA review.